`system` is the Messages API parameter where a role for Claude is set in the Python SDK. It sits alongside `model`, `max_tokens` and `messages` in the call to `client.messages.create`. Here it casts Claude Opus 5.6 (`claude-opus-5-6`) as a coding assistant specializing in Python, and the user's question travels separately in `messages`.

```python
import anthropic

client = anthropic.Anthropic()

message = client.messages.create(
    model="claude-opus-5-6",
    max_tokens=1024,
    system="You are a helpful coding assistant specializing in Python.",
    messages=[
        {"role": "user", "content": "How do I sort a list of dictionaries by key?"}
    ],
)

print(message.content)
```